**Q: New to Claude Code here. Sometimes a subagent runs for ages in the foreground. Is there a way to have long ones move to the background automatically?**

Set the environment variable `CLAUDE_AUTO_BACKGROUND_TASKS` to `1`. This force-enables automatic backgrounding of long-running agent tasks in Claude Code, and a subagent moves to the background after it has run for approximately two minutes.

```bash
export CLAUDE_AUTO_BACKGROUND_TASKS=1
claude
```

There is an exception. When Claude has queued a tool call, such as a file edit, behind the subagent, the subagent finishes in the foreground before that call starts. On Claude Code v2.1.212 or later, the variable also enables automatic backgrounding of long MCP (Model Context Protocol) tool calls in non-interactive mode, which is the mode you get with the `-p` flag.